A founder building a team collaboration app is deciding whether to show customers the name of the AI behind the agent in her product or keep it hidden behind her own brand. She looks for a company that faced the same choice.

Notion did. Anthropic describes three ways to implement Claude Managed Agents, its suite of APIs for building and deploying agents: as Claude-branded agents in the product, as an unbranded engine behind a company's own agent, or as internal agents. Notion went Claude-branded for its External Agents feature. Product manager Eric Liu explained: "The benefit of bringing in Claude is people trust the intelligence of the model and the experience." He also said Notion's vision is to be the command center for agents, letting teams use their favorite agent natively within Notion.